**Q: Our launch announcement has to pass the team checklist before it goes out. How should I word the request to Claude Tag so I can verify what comes back?**

In the Slack channel where the review is happening, name the document and the checklist, and ask for the section behind each call:

```text
@Claude review the launch announcement doc against the review checklist, and post one finding per item: met, not met, or unclear, plus the section you based each call on.
```

Asking for the section keeps each finding checkable, since you can open what Claude read. The channel needs a knowledge and docs connection, such as Google Drive, Notion, or Confluence, and Claude can reach only what the connected account can see there.